Yuki edited her repository's review guidelines on a feature branch, ran a bug check, and saw no sign that the new guidelines applied. She also keeps separate guidelines inside the `billing` folder and wonders when they count.

Claude Code's `/code-review` follows the root `REVIEW.md` from the `origin` remote's default branch, as of the last fetch. Her branch's copy is not the one it reads, so the change has to reach the default branch and she has to fetch it. This requires Claude Code v2.1.333 or later.

Subdirectory files have further conditions. When she passes a commit range or omits the target, the review also follows the default branch's `REVIEW.md` files in most subdirectories with committed changes, on v2.1.334 or later.

```text
/code-review HEAD~15..HEAD
```